A Go service for a radio station's playlist assistant occasionally has to alter an old message in a running chat. It already tells the API to discard the affected reasoning and carry on, and the developer now wants a log of what was thrown away.

Claude Sonnet 5.6 responses report this in a top-level array named `input_transformations`. In Go and C# it is `InputTransformations`, and in Java and PHP it is `inputTransformations`. The array lists the thinking blocks that failed the prefix check (the test that nothing before a block has changed) and were dropped.

The drops happen because the request sent the `thinking-binding-controls-2026-08-01` beta header with this setting:

```json
"thinking": {
  "type": "adaptive",
  "block_binding": { "prefix_mismatch_behavior": "drop_block" }
}
```

Treat `"drop_block"` as a stopgap, since dropping blocks can raise output tokens.